The **Provisioning** step of the Claude for Government tenant setup wizard is optional, though highly recommended. If the agency's identity provider supports SCIM, the tenant administrator can connect it here so that accounts are created automatically. On this step, the SCIM base URL appears under the label **Tenant URL**. The setup on the identity provider's side does not need to be finished before moving on to the next step.